**Why the host has to open pre-assigned rooms by hand**

A developer who wants breakout rooms to open on their own at the start of a Zoom meeting has no API for it. Even when rooms and their participants were set up in advance, opening them falls to the host, who must do so manually once the meeting begins. The Zoom plugin for Claude flags this warning as critical in its breakout rooms reference, under the heading "Cannot Auto-Open Pre-Assigned Rooms".